**When an MCP server asks something of a session's creator**

An MCP (Model Context Protocol) server can direct a request to the person who created a Managed Agents session on Amazon Bedrock. The beta API calls this an elicitation request and defines a single form for it, `BetaManagedAgentsBedrockMCPElicitationURLRequest`. That form is the sole variant of the type named `BetaManagedAgentsBedrockMCPElicitationRequest`.